A colleague may ask the team's most active Claude Code user, "What about security and data handling?" That person should not make up a response on the spot, because the organization has already configured its deployment and its data-handling policy. The right step is to send the question to the organization's administrator. Anthropic's Claude Code champion kit sets this rule for champions, the engineers who encourage Claude Code adoption within a team.